**Design note: classifying failures in a service built on the Anthropic Go SDK**

*Goal.* Route each failure from `anthropic-sdk-go` to the right owner by reading structured values.

*Request errors.* Since version 2.6.0 (2026-11-04), the SDK's `Error` has carried `Message`, `ErrorCode` and `Details`, and the client has offered `ErrorCode` constants to compare against. That release also brought types for error details and new values for the error type. Our classifier keys on `ErrorCode`, records `Message` for operators, and keeps a fallback branch for codes that it does not list.

*Billing branch.* Version 2.11.0 (2026-11-17) added the codes that this branch matches: `contract_spend_limit_reached`, which applies to messages, `user_profile_billing_not_authorized`, and the error codes for linked billing refusals. These go to whoever owns billing. The `billing_policy` request parameter appeared in the same release with beta support only, so any use of it stays behind a flag.

*Managed Agents branch.* Sessions have their own error types. Version 2.5.0 (2026-11-02) added `tool_use_limit_reached_error` and `compaction_limit_reached_error`, and we count them separately. The agent features that our sessions use are older: `url_sources` for the `web_fetch` tool config (1.79.0, 2026-10-07), workflows, multiagent configuration and filtering threads by status (1.80.0, 2026-10-09), and `execution_identity` on agents (1.81.0, 2026-10-14).

*Webhook branch.* External key failure and recovery have had webhook events since 2.11.0. A failure event opens an alert and a recovery event closes it.

*Decision.* Require 2.11.0 or later.